# Lab exercise: arrange the catch blocks for a Claude C# client

**Task.** A .NET method of your own, `RunClaudeStreamAsync()`, streams a Messages API response with the Claude C# SDK. Write handlers that report five situations separately: the monthly spend cap, any other 429, any other 4xx, a network problem, and a client timeout. `Report` is your logging helper.

**Solution.**

```csharp
using Anthropic.Exceptions;

try { await RunClaudeStreamAsync(); }
catch (Anthropic.Models.AnthropicEnforcedSpendLimitReachedException) { Report("spend cap"); }
catch (AnthropicRateLimitException) { Report("other 429"); }
catch (Anthropic4xxException) { Report("other 4xx"); }
catch (AnthropicIOException) { Report("failed before a response"); }
catch (System.IO.IOException) { Report("dropped in mid-stream"); }
catch (System.Threading.Tasks.TaskCanceledException) { Report("client timeout"); }
```

**Why this order.** A class catches its subclasses as well as itself. `AnthropicRateLimitException` would absorb the spend-cap exception, so the class for the specific error code goes above it. Note its namespace, `Anthropic.Models`. The rule is the same in Python and TypeScript, where `anthropic.EnforcedSpendLimitReachedError` or `Anthropic.EnforcedSpendLimitReachedError` precedes `RateLimitError`.

**Why two network handlers.** `AnthropicIOException` is for a connection failure before any response arrives. Once the stream is under way, a lost connection appears as .NET's own `IOException`.

**Why a .NET type for the timeout.** When the SDK stops waiting, C# code catches `TaskCanceledException`, which belongs to .NET.

**Extension.** Split the third handler by placing narrower classes from `Anthropic.Exceptions` above `Anthropic4xxException`, which takes every 4xx:

- `AnthropicBadRequestException` for 400
- `AnthropicUnauthorizedException` for 401
- `AnthropicForbiddenException` for 403
- `AnthropicNotFoundException` for 404
- `AnthropicConflictException` for 409
- `AnthropicContentTooLargeException` for 413
- `AnthropicUnprocessableEntityException` for 422